## Claude Code sessions that skip the organization's collector

Some Claude Code sessions never report to the OpenTelemetry collector that an organization names in the Enterprise Admin Console. Where the computer has no managed settings, these include sessions running on a claude.ai login, on an Anthropic API key, or on a base URL that the developer chose. Sessions started with `claude ssh` are left out whatever the computer. To find out about one particular session, ask the developer to run `/status` in it and read the **Telemetry** row.